A tester at a music lesson marketplace files a bug: after the connection drops, the iPhone app still shows the teacher's tile as if the lesson were running. The screen and the actual video session disagree, and the engineer, Aisha, finds scattered flags being set from different callbacks.

The Zoom plugin, a partner-built Claude plugin in Anthropic's knowledge-work-plugins repository, addresses this in its iOS Video SDK skill: "Prefer a deterministic session state machine to avoid UI desync." UI desync means the interface falling out of sync with the session. A deterministic state machine holds one current state, and a given event in a given state always leads to the same next state.

Two steps in the skill's implementation path bear on Aisha's fix. Her Zoom Video SDK app should map participant and media delegate events to UI state, and handle leave or disconnect with explicit cleanup.